**Exact `openssl` parameters for the dispatcher cert in self-hosted Claude Managed Agents on Kubernetes? And where does it go?**

The dispatcher, which assigns sessions to sandbox pods, serves this certificate, and the sandboxes trust it. It uses an EC P-384 key, lasts 825 days, and names the dispatcher's service addresses:

```bash
(umask 077 && openssl req -x509 -newkey ec -pkeyopt ec_paramgen_curve:P-384 -pkeyopt ec_param_enc:named_curve -nodes -days 825 \
  -subj "/CN=cma-dispatcher.cma.svc" \
  -addext "subjectAltName=DNS:cma-dispatcher.cma.svc,DNS:cma-dispatcher.cma.svc.cluster.local" \
  -keyout tls.key -out tls.crt)
kubectl -n cma create secret tls cma-dispatcher-tls --cert=tls.crt --key=tls.key --dry-run=client -o yaml | kubectl apply -f - &&
kubectl -n cma create configmap cma-dispatcher-ca --from-file=ca.crt=tls.crt --dry-run=client -o yaml | kubectl apply -f - && rm -f tls.key
```

It lands in two places in the `cma` namespace: the TLS Secret `cma-dispatcher-tls`, with certificate and key, and the ConfigMap `cma-dispatcher-ca`, where the certificate is named `ca.crt`. The last command deletes your local `tls.key`.